# Design note: data crossing the boundaries of the Rust MCP weather server

The weather server is a stdio Model Context Protocol (MCP) server with two tools, `get_alerts` and `get_forecast`. A tool is a function that an LLM can call with user approval. The server depends on the Rust SDK through this `Cargo.toml` line:

```toml
rmcp = { version = "3.4", features = ["server", "macros", "transport-io"] }
```

Data crosses three boundaries, and a different mechanism serves each one.

**Client to tool.** A client supplies arguments with its call. The server unwraps them with `Parameters`, found at `rmcp::handler::server::wrapper::Parameters`.

**Weather service to server.** The data originates at the National Weather Service API. Its base address, `https://api.weather.gov`, is stored in the constant `NWS_API_BASE`, and `USER_AGENT` is `"weather-app/1.0"`. Responses are deserialized with `serde` into structs, and `rename` attributes translate camelCase JSON keys into snake_case fields:

```rust
#[derive(Debug, Deserialize)]
struct ForecastPeriod {
    name: String,
    temperature: i32,
    #[serde(rename = "temperatureUnit")]
    temperature_unit: String,
    #[serde(rename = "windSpeed")]
    wind_speed: String,
    #[serde(rename = "windDirection")]
    wind_direction: String,
    #[serde(rename = "detailedForecast")]
    detailed_forecast: String,
}
```

The alert structs follow the same pattern, for instance `#[serde(rename = "areaDesc")] area_desc: Option<String>`.

**Tool to client.** A tool advertises the shape of its results as a JSON Schema. That schema is built by `schema_for_output`, at `rmcp::handler::server::tool::schema_for_output`.

The two `rmcp` items face opposite ways: `Parameters` deals with what a tool receives, and `schema_for_output` with what it returns.